**Deeper methodology and troubleshooting for single-cell QC**

A user running quality control (QC) on single-cell RNA-seq data may want to understand the method more deeply, or may hit a QC issue that needs troubleshooting. For either case, Claude is directed to load a dedicated reference document. The direction comes from the single-cell-rna-qc skill, part of the bio-research plugin in Anthropic's knowledge-work-plugins GitHub repository, and the document that it points to is `references/scverse_qc_guidelines.md`.